The stage order that `modernize-status` follows in the Code Modernization plugin begins with preflight, assess, map and extract-rules. Review comes next, when rules have been flagged for a person. Then comes brief, which needs approval, followed by the brief's Phase 1 command: `transform`, `uplift` or `reimagine`. After that, `verify` runs for what was built, and `harden` comes last. The command uses this order to choose its suggested next step.